Marcus's practice keeps client records in two connected systems. Looking at five drafted follow-up tasks from an estate review, he wants three as written, one reworded, and one dropped, and he wonders where they'll end up. The estate-and-tax-brief skill in Anthropic's Claude for Financial Advisors plugin tells Claude to create only the tasks the advisor approves, whether that is all of them, some of them, or edited versions.

The tasks go into the CRM that Step 1, the recap of what was discussed since the last meeting, read from. If more than one CRM was connected, that means the one the advisor named as book of record. Afterward Claude is to confirm with a short summary of what was written. The rule behind this is "Every CRM write pauses for advisor approval": Claude is told never to create a follow-up task the advisor hasn't seen and confirmed.